A market analyst's script asks Claude to read web pages and summarize them. Some very large pages fail, and her error handling lumps them in with every other failure, so she cannot tell which ones were simply too big.

Her script uses the web fetch tool (`web_fetch`) through the Anthropic TypeScript SDK, and version 0.125.0 (2026-09-10) added the error code `content_too_large` for that tool. On 0.125.0 or later she can check for that exact code and log those pages in their own category.

The tool gained another addition five days later, when version 0.126.0 (2026-09-15) added `url_sources` to the web fetch tool. Choosing 0.126.0 or later covers both. For Managed Agents, `url_sources` arrived separately: version 0.132.0 (2026-10-07) added it to the Managed Agents `web_fetch` tool config.